Blocking every tool in Claude Code takes one pattern, `"*"`, placed where a deny rule names its tool. The same freedom does not extend to allow rules, which reject globs (wildcard patterns) unless they are MCP globs. A deny rule that refers to a tool name Claude Code doesn't recognize triggers a warning at startup. These behaviors came with the glob pattern support for deny rules added in Claude Code 2.1.166.